The Definely plugin, found in the Claude marketplace and aimed at legal teams reviewing contracts, lists three tools for proofing and issues:

```
get_proof_issues_in_this_section
get_proof_summary_for_document
get_issues_list
```

As the names indicate, one is scoped to a section, one gives a proof summary for a document, and one is named for an issues list. They sit among the 20 tools on Definely's listing.